**Approving a site for one page or until revoked**

When a session in Claude Desktop on third-party (3P) runs in neither Auto mode nor bypass permissions mode, Claude needs the user's approval before acting on a site in the built-in browser. Approval gives Claude the same view of the site that the user has, signed-in pages included, and lets Claude interact with it. A user who wants to permit only the current page picks **Allow once**. To have the device remember the site, with removal possible later in **Settings**, the choice is **Always allow**.